The build broke at a pet-adoption site right after a developer added an abort route. The site sends hundreds of animal bios to Claude as one discounted asynchronous job, and the new Go line for stopping that job passes just two things: the context and the job's ID.

That job is a message batch, created with the Message Batches API, and canceling it in the Claude Go SDK takes three arguments. The third is a params struct, `anthropic.MessageBatchCancelParams{}`, which is required even when it is empty.

```go
canceled, err := client.Messages.Batches.Cancel(ctx, batch.ID, anthropic.MessageBatchCancelParams{})
if err != nil {
    log.Fatal(err)
}
fmt.Println(canceled.ProcessingStatus) // "canceling"
```

`Get` follows the same convention, with `anthropic.MessageBatchGetParams{}` after the batch ID, and so does `ResultsStreaming`, with `anthropic.MessageBatchResultsParams{}`.